**Which block gets `cache_control` when citations are on?**

*I tried to work out how to cache the citations that Claude returns. Am I aiming at the wrong thing?*

Yes. Citation blocks generated in responses cannot be cached directly, but the source documents they point to can. Put `cache_control` on the top-level `document` block, next to the citations setting. With the Python SDK, where `long_document` holds your text:

```python
client = anthropic.Anthropic()

response = client.messages.create(
    model="claude-opus-5-6",
    max_tokens=1024,
    messages=[{
        "role": "user",
        "content": [
            {
                "type": "document",
                "source": {"type": "text", "media_type": "text/plain", "data": long_document},
                "citations": {"enabled": True},
                "cache_control": {"type": "ephemeral"},
            },
            {"type": "text", "text": "Which sections cover installation?"},
        ],
    }],
)
```

Later Claude API requests that use the same document benefit from the cached content and can still return cited answers.